Suppose a Claude API request uses async tools and includes an image marked `"oversized_image": "error"`, and you want a retry on another model if a safety classifier refuses it. Naming the models yourself obliges each of them to support async tools. The image is also tested against every named model at the start, with the error's target size suiting them all. Leaving the choice to Anthropic's routing removes unsuitable candidates: those lacking async tools are skipped, and those that would resize the image are dropped. Server-side fallback (beta) calls the first a `fallbacks` list and the second default routing.